A string like `agent_011CZkYpogX7uDKUyvBTophP` uniquely identifies one Claude Managed Agent on Amazon Bedrock. After the `agent_` prefix, an optional `local_` segment and the digits `01`, it has 22 characters drawn from a set that omits `0`, `I`, `O` and lowercase `l`. The beta `GET /anthropic/v1/agents` endpoint returns it in each agent's `id` field, which matches this regular expression:

```
^agent_(local_)?01[1-9A-HJ-NP-Za-km-z]{22}$
```